**Getting an uploaded PDF out of a project**

*Compliance API, Claude Enterprise. Someone uploaded a PDF and a spreadsheet to a claude.ai project. How do I recognize them in the attachment list and fetch them?*

Look for entries whose `type` is `project_file`. That value marks a file upload, such as a PDF, an image, or a spreadsheet. Retrieve the content by calling the Download file content endpoint with the entry's ID.

These IDs begin with `claude_file_`, for example `claude_file_01UaT9wBcDfGhJkLmNpQrSv7`. In the new projects experience, where a project is one ongoing conversation that Claude coordinates, a `claude_proj_file_` prefix is used for them. Code that validates IDs against `claude_file_` alone would therefore reject legitimate file uploads from those projects.